**I uploaded a custom Skill with the Claude API yesterday, but it isn't showing up in claude.ai or Claude Code. How long does the sync take?**

It won't arrive, because custom Agent Skills do not sync across surfaces. A surface here means one of the places where you use Claude: the API, claude.ai, or Claude Code. A Skill uploaded to the API is not available on claude.ai or in Claude Code.

The gap runs in the other direction as well, so a custom Skill added on claude.ai or in Claude Code is not available to the API. Each surface requires its own upload and its own management. To use your Skill in all three places, set it up separately in each.